**What's next for Doctolib after its Claude Code agents, and what does its "software factory" idea mean?**

Anthropic's case study lists two priorities in order. Doctolib was replacing line-by-line code review with a risk-based model, in which AI assesses how much scrutiny each change requires. It would then turn to the stages after review: deploying and validating code. The "software factory" phrase comes from Mike Aidane, VP of Platform Engineering at Doctolib: "Our vision is a software factory where engineers build and maintain the agentic loops. Agents write most of the code. Engineers decide when to step in, steer, or raise a concern. The next step is focusing human attention where it matters most." Aidane presented this as a vision for Doctolib.